**What did Brian Impact Foundation itself say it got out of working with Anthropic?**

Soomin Syd Kim, Project Director at Brian Impact Foundation, summed it up in Anthropic's customer case study: "Partnering with Anthropic has helped our team of 13 discover a larger number of fellowship applications and review every application more thoroughly." She connected those two gains to fairness, saying they enable the foundation "to increase equity in our fellowship application process, strengthening our mission to support innovators using technology to make the world a better place."